**Who gets Prioritized Support routing with Claude?**

*A friend at another company says their Claude support requests get priority handling. We're on the Team plan and I'm an Owner. Do I get that too?*

Not on a Team plan. The feature your friend is probably describing is Prioritized Support routing, and it is available only on the Claude Enterprise plan. Even within an Enterprise organization, it doesn't cover every built-in role: Owners and the Primary Owner have it, while Users and Admins do not. So two conditions have to hold together, an Enterprise plan and an Owner or Primary Owner role. You meet the role condition as an Owner, but your Team plan doesn't include the feature.